Handwritten pages, whiteboard shots, receipts and recorded meetings saved in Evernote hold words that the user never typed, and they can still be found next to ordinary written notes. That is possible because search extends to text in scans, photos and images, as well as to audio and video that has been transcribed. The Claude marketplace listing for the Evernote plugin makes this claim for the Evernote MCP server, which links an Evernote account to AI tools.